A research assistant heard from a friend at another company that members can add their own Claude plugins to a company-wide library. She opens the plugin she created, looks at the top of its page, and sees no button for that.

The button is **Publish to org**, and whether it shows up depends on the **Publishing** setting an Owner has chosen for her Claude Team or Enterprise organization. When that setting is **Off**, the organization doesn't accept plugins from members, and **Publish to org** doesn't appear on a member's plugin. The other two values, **Requires review** and **Open**, let members submit or publish.

Sharing is a separate route. If sharing between members is on for her organization and role, she can use **Share** to give the plugin to specific colleagues by name or email address.